`McpClient.CreateAsync` opens the connection to a remote MCP server whose tools Claude will be given through the `IChatClient` implementation in the Anthropic C# SDK. It comes from the MCP C# SDK (`ModelContextProtocol`) and takes an `HttpClientTransport` with the server's `Endpoint`. The result of `ListToolsAsync()` then fills `ChatOptions.Tools`, and those options are passed to `GetResponseAsync`.

```csharp
using Anthropic;
using Microsoft.Extensions.AI;
using ModelContextProtocol.Client;

AnthropicClient client = new();

IChatClient chatClient = client.AsIChatClient("claude-opus-5-6")
    .AsBuilder()
    .UseFunctionInvocation()
    .Build();

McpClient learningServer = await McpClient.CreateAsync(
    new HttpClientTransport(new() { Endpoint = new("https://learn.microsoft.com/api/mcp") }));

ChatOptions options = new() { Tools = [.. await learningServer.ListToolsAsync()] };

Console.WriteLine(await chatClient.GetResponseAsync("Tell me about IChatClient", options));
```